Four linked competencies underpin productive work with AI in a small business, according to Anthropic's Claude Academy course "AI Fluency for small businesses." The first is Delegation, the second Description, the third Discernment, and the fourth Diligence. The opening lessons of the course introduce them alongside a definition of AI Fluency itself. Taken as a set, these four competencies go by the name 4D Framework.